**Pulling one synced plugin temporarily without losing the rest**

An Owner of a Claude Team or Enterprise organization who wants one broken repository-synced plugin out of members' hands only until it is repaired sets that plugin's availability to **Not available**. Removing the marketplace that supplies it would go much further: all of its plugins would be deleted for all members, permanently. The control to avoid for a temporary withdrawal is **Delete source**.